`claude_code.managed_settings_resolved` is an OpenTelemetry (OTel) event added to Claude Code in version 2.1.274 on September 17, 2026. It reports the sources of managed settings and the state of the policy helper. Redacted settings and digests are included in the event when this variable is set:

```
OTEL_LOG_MANAGED_SETTINGS=1
```